A help desk technician gets three tickets in an hour with the same complaint: messages to Claude will not send, yet each person's screenshot shows plenty of allowance left in both the 5-hour and 7-day windows.

The screenshots can be accurate. The **Usage** page in Claude for Government shows a person's own limits and nothing else. For users on a self-managed seat tier (a seat tier is the allowance package an administrator assigns), the organization also draws from a shared credit balance. If that balance runs out, users cannot send new messages. The same block applies when the organization reaches a spend cap that the tenant administrator set. In both cases nothing on the **Usage** page needs to look full, and the affected users should tell their organization owner.